A help desk technician's habit for any complaint after an update is to reinstall the previous version. A ticket arrives from an analyst whose laptop runs Claude Desktop on Amazon Bedrock and connects to a Linux server over SSH.

Before rolling back, the technician needs to ask one thing: has the analyst typed `/resume` to continue a Claude Code session saved on that server? The feature, which requires Claude Desktop 6.28899.6 or later and a Linux or macOS host, comes with checks, such as which provider the host uses and, where the host can tell who owns a file, the session file's owner and mode.

If the analyst has resumed a session this way, the device shouldn't be moved back to an earlier release, because an earlier release of Claude Desktop starts a resumed session without these checks.